**It's just a help-desk bot running on Claude, so it's non-promptable, correct? A tester did get it to write a short essay yesterday.**

That test result points to promptable. Claude Platform classifies an offering built on Claude by what its end customers can do, and support assistants can land in either class.

A support assistant is non-promptable if it answers only from your help content and declines everything else. It is promptable if end customers can also have it write code or an essay. If your customers can get the same essay that your tester did, the bot fits the promptable description, whatever its intended purpose. To fit the non-promptable description, it needs to stay within your help content and decline requests such as that one.